Zero data retention (ZDR) eligibility and stable status are two properties to check before adopting a Claude feature. For citing an application's own retrieved documents, both hold: the feature is ZDR-eligible, although Covered Models are subject to restrictions, and it is stable on Microsoft Foundry, Claude Platform on AWS, Amazon Bedrock, Amazon Bedrock (bedrock-runtime), the Google managed and Anthropic managed forms of Claude Models on Google Cloud, and the Claude API itself. The feature in question is search results, sent to Claude as `search_result` content blocks.